An illustrator has been told by a client that payment for a commission was sent on Solana. She has her own address and would like Claude to check the network for her, but she does not know whether a general blockchain plugin handles Solana or only Ethereum-style networks.

Solana is one of the supported protocols in BlockchainQuery, a free plugin in the Claude marketplace. The plugin lists five Solana tools, each beginning with `solana_get_`:

```
solana_get_balance
solana_get_account
solana_get_block
solana_get_transaction
solana_get_signatures
```

Their names cover balances, accounts, blocks, transactions and signatures. For her question, `solana_get_balance` and `solana_get_transaction` are the closest matches: one is named for what an address holds and the other for an individual transaction. BlockchainQuery gives Claude real-time access to this data through Pocket Network's decentralized RPC gateway.